Where do encrypted prompts, responses, and model reasoning go when a workspace uses Enterprise Frontier Safeguards (EFS, in beta)? They go to a bucket in your own cloud account. That encrypted content is Sealed Safety Data, storing it in your account is customer-owned storage, and the bucket that the workspace uses for it is the Safety data bucket. EFS makes this bucket mandatory, so a workspace that stops using customer-owned storage leaves EFS.